"Could not find SKILL.md in uploaded folder" is an error that can appear when uploading a skill for Claude. According to Anthropic's "The Complete Guide to Building Skills for Claude", its cause is that the file is not named exactly SKILL.md. The fix is to rename the file to SKILL.md, which is case-sensitive, and then confirm the name by listing the folder, where SKILL.md should appear:

```bash
ls -la
```